**New admin here. People on my team install plugins in Claude Code. Is there a way to limit that centrally and see what got installed?**

Yes, both are possible. Plugins count as an egress path in Claude Code, which means they are one of the ways session content can leave a machine. Administrators restrict them through managed settings, using these four keys:

- `strictKnownMarketplaces`
- `disableSideloadFlags`
- `syncClaudeAiPlugins`
- `syncClaudeAiSkills`

Visibility comes from Claude Code's OpenTelemetry export. Two events record plugin activity: `plugin_installed` and `plugin_loaded`. To learn which plugin was installed and where it came from, query `plugin_installed` for the attributes `plugin.name`, `marketplace.name` and `marketplace.is_official`.